**Q: I'm paying for an advisor on my Managed Agents session, but the advice shows up redacted. If I can't see it, my agent can't either, right? It feels like wasted money.**

The agent does see it. In Claude Managed Agents (beta header `managed-agents-2026-04-01`), redaction affects what you as the developer observe and has no effect on what the agent uses. The working model reads the advisor model's guidance in full whether your events show text or `{"type": "redacted"}` placeholder blocks, so the result still benefits from the consultation. Take an agent designing a refunds API: its consultation can come back redacted in your event stream while the agent goes on to revise its idempotency design based on that advice. The advisor's tokens are billed in addition to the primary thread's tokens, and the advisor thread's `usage` shows you the amount.